Asking Claude Code to find all instances of a vague pattern in a billion-line codebase will run into context-window limits before any work starts, Anthropic warned in May 2026. That limit is why starting context matters: CLAUDE.md files and skills tell Claude where to look, and Anthropic says teams that invest in codebase setup see better results. In exchange, there is no centralized index or embedding pipeline to go stale while thousands of engineers commit code, since each developer's instance reads the live codebase. Anthropic's name for this approach is agentic search.